Sofia finishes a customer meeting and tells Claude, "log my call with" the company. The meeting wasn't recorded, and she asks whether Claude can work it out from the invitation.

It will not. The call-prep skill in the Common Room plugin tells Claude never to infer what happened from the calendar entry alone. When a seller asks to log a call or what came out of it, the skill takes its account of the call in this order:

1. The transcript or call analysis from `~~conversation intelligence` (Zoom, Gong), if connected.
2. Call recording activity in Common Room.
3. The seller's notes.

If none of these exists, Claude asks for notes. Sofia has no transcript or recording, so she supplies her own notes, and Claude works from those. Nothing is written to Common Room without her approval.